`IZoomSDKVideoSource`, `IZoomSDKVirtualAudioMicEvent` and `IZoomSDKShareSource` are the three "send" interfaces for raw data in the Zoom Meeting SDK for Windows, as described in the Zoom plugin from anthropics/knowledge-work-plugins. The first acts as a virtual camera and sends video. The second acts as a virtual microphone and sends audio. The third is a virtual share source, and it sends screen share content into the meeting.